**What comes back after a Claude Tag credential is changed**

Status 200 signals that the change went through, and the body is the credential itself. Identifiers arrive in `id` and `bundle_id`, the object's kind in `type`, and its label in `display_name`. Scope is given by `allowed_hosts` and `path_prefixes`, the authentication method by `auth`, and times by `created_at`, `updated_at` and `last_used_at`. A `read_only` flag completes the set. This is the object returned for a Claude Tag Bundle credential by the Claude API's beta Update Bundle Credential endpoint.